REVIEW.md is a file in which a team keeps its code review instructions, placed at the root of a repository. According to an entry in Anthropic's claude.com changelog dated Nov 30, 2026, local code reviews in Claude Code now follow those instructions. The copy of the file that Claude Code follows is the root REVIEW.md on the repository's default branch.